**Prefill continuation request (Python SDK, Claude Haiku 4.5)**

The prefill continuation pattern from the Claude Cookbook notebook of May 8, 2024 makes a second `client.messages.create` call in the Anthropic Python SDK. It repeats the original user prompt unchanged and adds the truncated output as the last message, with the `assistant` role. It works only on legacy Claude Haiku 4.5, and current models return a 400.

```python
import anthropic

client = anthropic.Anthropic()
MODEL_NAME = "claude-haiku-4-5"
prompt = "Please write five stories. Each should be at least 1000 words."

message = client.messages.create(
    model=MODEL_NAME,
    max_tokens=4096,
    messages=[{"role": "user", "content": prompt}],
)

message2 = client.messages.create(
    model=MODEL_NAME,
    max_tokens=4096,
    messages=[
        {"role": "user", "content": prompt},
        {"role": "assistant", "content": message.content[0].text},
    ],
)
```